Suppose this Python call to the Claude Tag API (beta, Claude Enterprise only) succeeded earlier and now fails with `404` because the channel's ID changed:

```python
client = anthropic.Anthropic()

channel = client.beta.organization.claude_tag.slack_channels.retrieve(
    "slch_011CZkZmRt4vNq8sHbYw2KdX"
)
```

Just two events can give a Slack channel or workspace a different `slch_` or `slws_` ID. Either it was taken out of Claude Tag and later set up anew, which is called removal, or a person repeated a channel's setup in claude.ai with read-only mode off and the old record was swapped out, which is called replacement.